Reviewing a pull request for an amateur football league's match-report writer, a senior engineer sees one added line that makes long reports stream into the `post_report` tool, and no other change. She asks what else must ship with it.

The line is `eager_input_streaming: true`, which makes the Claude API send tool input unbuffered and unvalidated on streamed requests. A client that uses it always needs four safeguards:

1. Validate the parsed input against the tool's schema before the tool runs.
2. Run tools only when `stop_reason == "tool_use"`.
3. Guard the exceptions that the SDKs raise for JSON they cannot parse at all.
4. On failure, send Claude an error `tool_result` if the client holds the `tool_use` block; if the SDK raised before the block completed, re-issue the request.

The first two matter because malformed or cut-off input often parses without any exception.